Memory in redesigned Claude projects covers both project details and the user's working and communication style. Anthropic's examples of details Claude can remember are that the release moved to Friday, why the export was dropped, and who to check in with before touching the billing service. Users can also ask Claude to adjust how often it checks in, how frequently it starts new threads (the sessions that do the project's work), or how detailed it makes each update.